**The `slack_grid_channel` source**

`slack_grid_channel` is one of the nested attributes in the `sources` schema of `anthropic_beta_claude_tag_slack_workspace`, the Anthropic Terraform provider's (public beta) resource for a connected Slack workspace. It occurs, for example, under `sources.instructions` and `sources.model`. Its read-only `slack` attribute holds Slack's own identifiers for the channel under another workspace:

- `channel_id` is Slack's identifier for the channel and starts with `C` or `G`, such as `C0456EFGH`.
- `workspace_id` is Slack's identifier for the workspace the channel is in and starts with `T`, such as `T0123ABCD`.

```text
sources.model.slack_grid_channel.slack.channel_id
sources.model.slack_grid_channel.slack.workspace_id
```